A product manager at a logistics startup has a feature idea scribbled in a notebook and needs a proper requirements document before Thursday's planning meeting. She would like Claude to turn the idea into something engineers can read.

The write-spec skill does this job. It is part of the product-management plugin in Anthropic's GitHub repository anthropics/knowledge-work-plugins, and it writes a feature specification or product requirements document (PRD) from a problem statement or feature idea. Its usage line is:

```
/write-spec $ARGUMENTS
```

The argument hint is "<feature or problem statement>", so she types the command followed by her idea in plain words. The plugin is installed with:

```
claude plugin marketplace add anthropics/knowledge-work-plugins
claude plugin install product-management@knowledge-work-plugins
```